**Which database topics do the Supersql plugin's skills cover?**

The listing for Supersql, a plugin in the Claude marketplace, names six areas that its skills cover: connecting to a database, a database health check, indexes, schema design, slow queries and moving to Postgres. Between them they run from getting a connection working, through designing tables and speeding up queries, to migrating onto Postgres. The listing also shows individual skills by name, including `supersql-connect-database` for connection strings and `supersql-check-numbers` for tracking down wrong results in SQL.